The three states of `prefix_mismatch_behavior`, the field that sets how the Claude API handles a `thinking` block whose preceding conversation was edited, were tested on Claude Fable 5.2 on 2026-11-25. With `"drop_block"`, the edited history produced a drop with the reason `prefix_binding_mismatch`. With `"error"`, the result was a 400. With the field left unset, the result was also a 400, and it occurred both when the beta header was sent and when it was omitted.